The tres-ledger-link skill belongs to the TRES Finance plugin for Claude Code, which is published in the anthropics/claude-plugins-community GitHub repository. It builds a TRES Finance dashboard URL that opens the Transactions tab of the ledger with a precise set of filters applied, covering date range, wallets, assets, tags, status, amount and more. The finished link can be shared with a customer or reused. The skill is meant to run when a user asks for a "ledger link", a "dashboard link" or a "filter URL", or asks to send a customer a link to some filtered view.